Elena manages five engineering channels in Slack, and each needs Claude to have the same Sentry connection, the same two repositories, and the same short guidance. She keeps a checklist and repeats the setup by hand whenever a channel is added.

A Claude Tag bundle replaces the checklist. It is a named set of connectors, repositories, domain entries, plugins, and instructions that Claude takes on wherever the bundle applies, so a group of channels gets identical access from one definition. A bundle also lets Elena add a connector, meaning Claude's own credential for a tool, to only some channels from the start. Bundles are managed on the **Bundles** tab under **Claude's access** in **Organization settings > Claude Tag**, and adding them requires the **Owner** role or the **Claude Tag Admin** permission.